Rafael has AWS credentials exported in his shell and wants to create a container for agent memories from the terminal, without writing an application first.

He can create a memory store in the Managed Agents beta of the Claude API on Amazon Bedrock with curl, which signs the request with AWS Signature Version 4 (SigV4):

```bash
curl https://bedrock.$AWS_REGION.amazonaws.com/anthropic/v1/memory_stores \
    -H 'Content-Type: application/json' \
    -H 'anthropic-version: 2026-10-21' \
    -H 'anthropic-beta: managed-agents-2026-04-01' \
    --aws-sigv4 "aws:amz:$AWS_REGION:bedrock" \
    --user "$AWS_ACCESS_KEY_ID:$AWS_SECRET_ACCESS_KEY" \
    -H "x-amz-security-token: $AWS_SESSION_TOKEN" \
    -d '{
          "name": "User Preferences",
          "description": "Per-user preferences and project context."
        }'
```

The `--aws-sigv4` option names his region and the `bedrock` service, `--user` passes the access key ID and secret key, and the `x-amz-security-token` header carries the session token. A 200 response returns the new store with its `memstore_` ID.